**How many stacks and buckets should I budget for customer-managed EFS storage on AWS? And where do I get the template?**

One of each. Anthropic's CloudFormation template for Enterprise Frontier Safeguards (EFS), `customer-bucket-setup.yaml`, runs as a single stack. It creates one S3 bucket that holds retained data, transcripts and review files together, the KMS key that encrypts the bucket, and seven IAM roles that Anthropic assumes.

Get the file from the Claude Console, and deploy it unchanged. The copy published in Anthropic's documentation exists only to be read: it shows `o-xxxxxxxxxx` in the spot where Anthropic's AWS organization ID belongs, and a setup built from it fails "Test setup".